**My client polls `tasks/get`, gets `input_required`, and then I'm stuck because there's no question in the response. Following the SEP-2322 example, did the server forget a field?**

Nothing is missing. In the persistent workflow example of MCP proposal SEP-2322 (Multi Round-Trip Requests, created 2026-02-03), `tasks/get` reports the task's status without the input requests. To learn what input is required, the client calls `tasks/result` with the `taskId`:

```json
{
  "jsonrpc": "2.0",
  "id": 3,
  "method": "tasks/result",
  "params": { "taskId": "echo_dc792e24-01b5-4c0a-abcb-0559848ca3c5" }
}
```

The server's answer to that call carries the `inputRequests`. SEP-2322 preserves the design as accepted, so consult the current MCP specification for later changes.